`find-and-enrich-company` (Clay) and `apollo_organizations_enrich` (Apollo) are the tools that the lead-triage skill in Anthropic's small-business plugin calls, once per email domain, to enrich leads with no associated HubSpot company. With Clay, the skill reads industry and employee count from the returned company data points, and it batches through `find-and-enrich-list-of-contacts` when the connector offers it for the whole set. With Apollo, it reads the fields `industry` and `estimated_num_employees`.